**Putting together a slide on Claude prompt caching. Was the original claim 90% off latency or 90% off cost? I keep swapping them.**

The 90 percent figure was for cost. When prompt caching (caching prompts and reusing them) entered beta in the Claude API on August 14, 2024, Anthropic said it could reduce costs by up to 90 percent and latency by up to 80 percent. Keep the words "up to" on your slide, because both numbers were ceilings and not guaranteed savings. Avoid turning the cost number into a universal price, too: the price of a cache read differs by model, so no single figure holds for every Claude model.